**Worked example: sorting three workloads for the advisor tool**

A team runs three features on the Claude API and considers the advisor tool (beta, header `advisor-tool-2026-03-01`), which lets an executor model consult a higher-intelligence advisor model for guidance mid-generation.

**Feature 1: a research pipeline on `claude-haiku-5-5`.** The team wants a step up in intelligence. Adding an Opus or Fable advisor would cost more than Haiku alone, but less than replacing the executor with a larger model. The pipeline becomes a candidate.

**Feature 2: a coding agent on `claude-sonnet-5`.** For Sonnet on complex tasks, a higher-tier advisor is a good fit. An Opus advisor keeps total cost similar or lower, whereas Claude Fable 5.2 maximizes the quality lift. The team cares most about cost here, so it starts with `claude-opus-5-6` as the advisor.

**Feature 3: a single-turn Q&A box.** With nothing to plan, this is a weaker fit, and the team leaves it unchanged. The same caution would apply to a pure pass-through picker where users select their own cost and quality tradeoff, or to work that needs the advisor model's full capability on every turn.

**Checking the models.** The supported list includes `claude-haiku-5-5`, `claude-sonnet-5`, `claude-opus-5-6` and `claude-fable-5-2`. Being supported is not sufficient, because executor and advisor must also form a valid pair. `claude-sonnet-5` with `claude-opus-5-6` is one such pair, and the team verifies its Haiku pairing separately.

**Measuring.** Outcomes are task-dependent, and the gain narrows as the executor's capability nears the advisor's. The team therefore evaluates both candidates on its own tasks, with and without the advisor.